**Briefing: Setup Answers That Shape Later Work in employment-legal**

This briefing is for counsel adopting the employment-legal plugin from Anthropic's claude-for-legal repository. Several items recorded by its setup skill, cold-start-interview, carry into later work.

**Plugin-wide settings.** The skill has Claude add `## Who's using this`, `## Available integrations` and `## Outputs` to the plugin's config CLAUDE.md, placed directly after the first section and modeled on the template at `${CLAUDE_PLUGIN_ROOT}/CLAUDE.md`. Which work-product header appears, and how features fall back when a connector is missing, is driven by these sections across every skill.

**Integration status.** Each integration receives one of three marks. A ✓ means connected and tested. A ⚪ means configured but not verified, given when the connector cannot be probed and accompanied by a one-line how-to for confirming in MCP settings. A ✗ means not found, and the entry states the manual fallback and how to connect. Anyone who connects a tool after setup should re-run `/employment-legal:cold-start-interview --check-integrations`.

**Geography.** The interview asks whether the company is remote-first or office-based. The skill's reason is that a remote-first workforce keeps widening the jurisdictional footprint, the set of places with employees, without anyone telling the legal team. Location affects offer letters because restrictive covenants differ by state: the skill's example is that a non-compete is unenforceable in California but fine in Florida.

**High-risk termination flags.** The interview asks what makes a termination risky and names these candidates:

- a recent harassment, discrimination or whistleblower complaint
- a recent return from protected leave
- protected class together with thin documentation
- anything else that has caused the user trouble before

The flags feed /termination-review, and every future termination memo is checked against them before that skill concludes.